Each prompt tweak in a court-ruling digest for journalists triggers another round of emails to the retired judges who advise the product. They wrote the reference summaries, and they cannot reread every output that Claude produces through the Claude API.

The review can be split between two evaluation methods. LLM-based grading uses an LLM such as Claude to evaluate generated summaries against a scoring rubric. The rubric can be tailored to the product's specific needs and can assess factors such as accuracy, completeness and coherence.

Human evaluation has legal experts judge the generated summaries, in addition to creating the references. It is expensive and time-consuming at scale, so it is often done on a few summaries as a validation check before deploying to production.

The developer can run rubric grading after each prompt change and ask the judges to read a small sample before launch.